Before handing a new workstation to the genomics group, a research computing administrator wants to try the open-chromatin pipeline once without touching anyone's real samples. He also needs to know how long to wait and what a finished run should leave behind. The nf-core/atacseq reference in the bio-research plugin (GitHub repository anthropics/knowledge-work-plugins) supplies a test command for version 2.1.2:

```bash
nextflow run nf-core/atacseq -r 2.1.2 -profile test,docker --outdir test_atacseq
```

The command selects the `test` and `docker` profiles and sets the output folder to `test_atacseq`. According to the plugin's reference, the run is expected to take about 15 minutes and to create peaks and BigWig tracks, the coverage files used in genome browsers. The administrator can compare his run with those expectations.